**Is `.worktreeinclude` only for the `--worktree` flag?**

I believed `.worktreeinclude`, the file listing gitignored files to copy into new worktrees, only mattered when launching Claude Code with `--worktree`. Do subagents get those files? And what about our repo that uses a `WorktreeCreate` hook?

Its scope is wider than the flag. The file covers every worktree that Claude Code creates with git, which includes:

- worktrees started with `--worktree`
- worktrees for subagents
- parallel sessions in the desktop app

The hook is the exception. A `WorktreeCreate` hook replaces Claude Code's default `git worktree` logic entirely, so in that repository you need to copy the files from within the hook script.